**`RateLimitError`, `RateLimitException` and the Go and Rust checks for 429**

`RateLimitError` is the Ruby SDK's class for a 429 response from the Claude API, and `RateLimitException` plays that role in the Java and PHP SDKs. Go code tests `apierr.StatusCode == http.StatusTooManyRequests`, where `apierr` is a `*anthropic.Error`. Rust code uses the arm `CallError::Api(error) if error.kind() == ApiErrorKind::RateLimit`. The Ruby, Java and PHP classes also catch their narrower spend-limit subclass, so that subclass's handler belongs above them:

```ruby
begin
  # Claude API call
rescue Anthropic::EnforcedSpendLimitReachedError => e
  # monthly spend cap reached
rescue Anthropic::Errors::RateLimitError => e
  # any other 429
end
```